**First week with the Claude API. I defined a `get_weather` tool with a name, description and schema. Once Claude decides to use it, what's left for me to do?**

Three steps belong to your application. A user-defined tool is one that your code implements, and when Claude uses it, the response contains a `tool_use` block carrying the input Claude chose, such as `{"location": "Paris"}`. First, execute your weather function with that input. Second, send the output back to the Claude API in a `tool_result` message. Third, continue the conversation so Claude can work with the result. Server-side tools such as code execution differ here, because they run on Anthropic's infrastructure and need no execution on your side.